# Worked Example: Two Zoom RTMS Bots, Two Retry Configurations

Suppose a developer runs two bots built from the RTMS bot example in the partner-built Zoom plugin for Claude. RTMS (Real-Time Media Streams) delivers meeting media to a bot over WebSockets. One bot covers critical meetings in production, and the other does cost-sensitive batch processing.

Four settings govern retries. For the initial connection, `connection_max_attempts` defaults to 5 and `connection_retry_delay_ms` to 5000 (5s). For reconnecting mid-stream, `reconnect_max_attempts` defaults to 3 and `reconnect_base_delay_ms` to 2000 (2s).

**The production bot.** The example says critical meetings or unstable networks justify more reconnect attempts, and slow or congested networks justify more connection attempts. Its aggressive profile for a high-priority production bot raises both and sets the keep-alive ping interval to the minimum:

```bash
export RTMS_CONNECTION_MAX_ATTEMPTS=10
export RTMS_CONNECTION_RETRY_DELAY_MS=3000      # 3s
export RTMS_RECONNECT_MAX_ATTEMPTS=5
export RTMS_RECONNECT_BASE_DELAY_MS=1000        # 1s
export RTMS_KEEPALIVE_INTERVAL_MS=3000          # 3s (minimum)
```

**The batch bot.** Cost-sensitive batch work is the stated reason to lower `reconnect_max_attempts`. The conservative profile drops it to 2 and lengthens the delays:

```bash
export RTMS_CONNECTION_MAX_ATTEMPTS=3
export RTMS_CONNECTION_RETRY_DELAY_MS=10000     # 10s
export RTMS_RECONNECT_MAX_ATTEMPTS=2
export RTMS_RECONNECT_BASE_DELAY_MS=5000        # 5s
export RTMS_KEEPALIVE_INTERVAL_MS=15000         # 15s
```

**Adjusting for the network.** If either bot faced high latency, the example's guidance would be to increase the connection retry delay, and international connections would call for a larger reconnect base delay. On a local network both delays can come down. Where failures must be detected quickly, `connection_max_attempts` should be reduced.